**Worked example: git actions under Claude Code's auto mode**

Suppose a developer works in a team's private repository with Claude Code in auto mode, where a classifier reviews each tool call in place of a permission prompt. The steps below follow the behavior Anthropic described on August 7, 2026.

**Step 1: discarding changes.** Claude proposes this command:

```
git reset --hard
```

A command like this could discard uncommitted work, so the classifier sees the repository's current git status first. That lets auto mode know what is being reset.

**Step 2: pushing.** Before a git push or pull request runs, the classifier checks whether the destination is public, private, or trusted. The same push can be routine or an exfiltration depending on where it lands. If the team's private code were headed for a public repository, that is the case the classifier is designed to flag. The destination check makes enforceable the classifier's explicit rules, which distinguish secrets and potentially sensitive or confidential information and say where each can be accessed and shared.

**Step 3: sending data out.** Data exfiltration, such as sending code or secrets somewhere external, is a hard deny: a category the classifier is designed never to approve. The developer has to switch out of auto mode or run the command personally. Organizations can add their own hard deny rules through settings, for actions never allowed even when their users request them.

**Related testing.** In a find-fix-verify engagement, Apollo Research shared successful attacks and recommendations, and Anthropic hardened the classifier primarily by adding context of this kind: repository visibility, git state, and data-handling rules.